Why can a role not run synchronous inference when its sole policy denies just batch creation and file upload? On Claude Platform on AWS, that Zero Data Retention (ZDR) lockdown leaves synchronous inference undenied, but nothing in it grants the right to call a model or do anything else. An Allow policy must be attached as well. A custom policy permitting synchronous inference on one workspace fills the gap, and so does the AWS managed policy `AnthropicInferenceAccess`.